Premium members of a genealogy DNA site unlock a slow relative-matching tool partway through a chat. The developer introduces it with a `tool_addition` block and keeps the conversation on a message thread. The first "still working" reply for the new tool comes back as a 404.

This outcome is expected on the Claude Messages API. With mid-conversation tool changes (beta), a custom tool that a `tool_addition` block defines can have async calls, which keep running and report later. On a message thread, though, a running result or a late result for such a tool is expected to return a 404 error with the code `thread_not_found`.

To recover, replay the conversation from the app's own copy in a new create request that includes the result. A create request accepts every result that a request without `thread` accepts. On some threads, each request with a later result returns the error again.